# Worked example: taking a team from one request to ongoing work in Claude Tag

Priya leads a small team and wants Claude to take on more in Claude Tag. She follows Claude Academy's "Introduction to Claude Tag" course and maps three goals onto its lessons.

**Goal 1: get a single task done properly.** Priya studies "Write a request Claude can work with", the lesson through which the course teaches running one task well.

**Goal 2: depend less on someone tagging Claude.** Her teammates post questions in a channel and forget the tag. The course's answer is proactivity, the Claude Tag capability under which Claude can reply even though no one tagged it. Priya also has a summary that the team needs every week. Because that job repeats, she reads "Put recurring work on a schedule", since Claude Tag supports scheduling recurring work.

**Goal 3: hand over something bigger.** Once it has covered the single task, the course extends Claude's ownership to larger tasks and to work that is ongoing. Priya takes "Expand what Claude owns" and then "Review your team's habits", which turns attention to how the team itself works.

With the lessons behind her, Priya sets aside 15 minutes for the course quiz. It is the only quiz in "Introduction to Claude Tag", and the completion badge comes right after it.